An overnight catalogue-migration agent hits its spending cap with several scripts half done and one approval pending. The operator wants to approve first and raise the cap afterwards.

That order can lose work in a Claude Managed Agents session with async tools, where scripts run alongside the agent. At the session's `budget`, the server ends a script that makes another call after its first budget error. It also ends scripts that it had paused because the agent has a lot of unread output. To keep those scripts, raise or remove the budget before any open call on their thread gets a result. For a call waiting on the operator, that means changing the budget before answering.

One more case applies at the budget: if only MCP Tasks run on a thread, the server cancels them and ends their scripts.